**Before we commit to anything, is there a way to see who at our company has a personal Claude account? I'd love a spreadsheet to share with IT.**

There is. Once a Claude Enterprise admin has verified the company domain, they can view every existing personal account (Free, Pro, and Max) on that domain that isn't already in the organization. Each entry shows the email address, plan type, account creation date, and last active date, and the list can be exported as a CSV.

Use it to size up the migration before initiating a domain claim, the process that moves those accounts into your Enterprise workspace. Check which accounts are in your identity provider (IdP) and which aren't, because people missing from the IdP can't sign in after migration unless you add them.